**Q: GitHub connector, no client ID, Claude Desktop on 3P. Prerequisites?**

There are two. First, each person signs in to the GitHub CLI before connecting, because without a `clientId` the connector borrows that sign-in:

```sh
gh auth login
```

People who use GitHub Enterprise Server add the `--hostname` option to that command.

Second, the app itself must be current. Older versions of Claude Desktop on 3P drop a GitHub entry in `managedMcpServers` that has no `clientId`, so the connector will not be set up on those devices. Administrators should update the app first and roll out the entry afterward. Once both steps are done, pressing **Connect** asks whether Claude may use the person's `gh` sign-in.